supersql-cleaning-files is a skill included in the Supersql plugin for Claude. It cleans messy CSV, Excel and Parquet files using DuckDB SQL. The steps given in its listing are to read the file as text, find the bad values, cast, trim, remove duplicates and then save the file.